**We already have a commitment with Anthropic. Can it go toward buying Harvey?**

Yes. Harvey, the legal AI platform powered by Claude, is available through the Claude Marketplace, and its listing says that an organization with an existing Anthropic commitment can apply that commitment there. The option depends on already having such a commitment in place. The Harvey page on the marketplace shows a "Request to buy" option, and its purchasing section invites organizations to get in touch, saying "Contact our team to find the right path for your organization."